`apiKey`, an option passed to `new Anthropic()` in the Anthropic TypeScript SDK, has the default value `process.env["ANTHROPIC_API_KEY"]`. Writing it out is optional, so the two clients below use the same Claude API key. One case calls for an extra step: when the key is a personal or service account key scoped to the organization, set the workspace ID in the `anthropic-workspace-id` request header.

```typescript
const explicit = new Anthropic({
  apiKey: process.env["ANTHROPIC_API_KEY"] // This is the default and can be omitted
});

const implicit = new Anthropic();
```